A consultant maintains Zoom integrations for several clients. After he moves one script to a new machine, Zoom replies that it doesn't accept his login details.

The response is HTTP 401 with this body:

```json
{
  "code": 200,
  "message": "Invalid credentials."
}
```

The Zoom plugin's common-errors reference treats this as a missing or invalid token. The plugin is partner-built and sits in Anthropic's knowledge-work-plugins repository. Its reference advises three checks. First, confirm that the header is present in the form `Authorization: Bearer ACCESS_TOKEN`. Second, verify the token format, which should be JWT. Third, make sure the token is for the correct account.

The third check matters for someone who holds tokens for many clients. This case is also distinct from an expired token, which Zoom reports as code `201`, and from missing scopes, which it reports as code `4700`.